A researcher needs a dashboard for her survey data. She can't describe the look she wants, though she is sure she would know it on sight.

The author of "A field guide to Claude Fable 5" finds visual design difficult to articulate in the same way, and asks Claude for several design approaches to an artifact. One example prompt reads: "I want a dashboard for this data but I have no visual taste and don't know what's possible. Make me an HTML page with 4 wildly different design directions so I can react to them."

A second prompt lets the layout be judged before a backend is wired up: "Before wiring anything up, make a single HTML file mocking the new editor toolbar with fake data. I want to react to the layout before you touch the real app." The researcher can adapt either one.